1 in 277 biomedical papers in early 2026 contained at least one fabricated reference, according to the Claude marketplace listing for Scholar Sidekick, a plugin that resolves, formats and checks scholarly citations. The figure counts papers rather than references and applies to biomedical literature in that period. The listing attributes the finding to Topaz et al. (Lancet 2026).